# Briefing: clinical status in the Binder Gauntlet reference panel

**Subject.** The back-tests page of Binder Gauntlet, Anthropic's guide and skill for designing and checking de novo miniprotein binders, lists 24 public-sequence proteins as a developability yardstick. Sixteen are marketed or clinical-stage and eight are research proteins.

**Provenance of the status column.** Each status is public record, drawn from labels and company statements. It is included so the table can be read, and it was not re-verified for the back-tests page.

**Marketed entries with a qualification, as listed.**
- Aprotinin is marketed and was suspended for some years after a safety trial.
- Desirudin (hirudin variant 1) was marketed and later commercially discontinued.
- Ecallantide, an engineered Kunitz domain, is marketed with an anaphylaxis warning on its label.
- Brolucizumab, a single-chain Fv (antibody variable regions in one chain), is marketed with a post-marketing immunogenicity and retinal-vasculitis signal.
- Ozoralizumab, a trivalent single-domain protein, is marketed in Japan.

**Entries tied to stopped or missed programmes, as listed.**
- Vobarilizumab, a bispecific single-domain protein, stopped after phase 2.
- Neoleukin-2/15, a de novo interleukin-2 mimetic, is the parent of a clinical candidate discontinued in phase 1.
- The adnectin domain of taldefgrobep alfa (residues 244–340) belongs to an Fc fusion whose phase 3 missed its primary endpoint.

**Limit on interpretation.** The back-tests page points out that failures rarely publish their sequences. The failures and safety cases it was able to include failed for reasons that no sequence descriptor measures: pre-existing antibodies to a single-chain Fv framework together with an intravitreal route, efficacy, and portfolio decisions.